**I already set `effort` on my Claude requests. Isn't a task budget just another name for the same control?**

They govern different things and complement each other. The effort parameter determines how thoroughly Claude reasons about each individual step. A task budget, a beta feature enabled with the header `task-budgets-2026-03-13`, caps the total work Claude can do across an agentic loop, counting thinking, tool calls, tool results, and output. That budget is advisory.

On a supported model such as `claude-opus-5-6`, both settings can sit in the same `output_config`, shown here in Python:

```python
output_config={
    "effort": "high",
    "task_budget": {"type": "tokens", "total": 64000},
}
```

This asks for high effort on each step, with 64,000 tokens for the loop overall.